**`claude mcp list` and `claude mcp get`: security change**

`claude mcp list` and `claude mcp get` received a security change in Claude Code 2.1.196 (June 29, 2026). The commands stopped spawning MCP (Model Context Protocol) servers from `.mcp.json` that a repository had approved for itself through a committed `.claude/settings.json`. In untrusted workspaces, the status shown was `⏸ Pending approval`.